**AWS person here. Which Bedrock endpoint hosts Claude Opus 4.5, and what do I pass as the model?**

Claude Opus 4.5 runs on Amazon Bedrock's `bedrock-runtime` endpoint, the one that serves the InvokeModel and Converse APIs. It takes a Bedrock-style model ID there instead of the Claude API form:

```text
global.anthropic.claude-opus-4-5-20251101-v1:0
```

Copy the whole string, including the `global.anthropic.` prefix and the `-v1:0` suffix. Claude Platform on AWS is a separate offering from Bedrock and names the same model `claude-opus-4-5`, so check which of the two you are calling. Before building something new on it, consider that Claude Opus 4.5 is deprecated, retires on January 22, 2027, and has Claude Opus 5.6 as its recommended replacement.